**The encryption key couldn't be added.** is the failure message that Claude Enterprise shows when the check on a new customer-managed encryption key (CMEK) doesn't succeed; find the cause and retry. The check runs after you click **Add** for an AWS KMS key and can last up to 30 seconds. Success displays **Encryption key configured.** instead, and from that point the key protects newly written data only.